**cosign error `tuf refresh failed` for an MCP tunnel release**

`tuf refresh failed` is an error that cosign can print when you verify a release of the Claude Enterprise MCP tunnel chart or images. It has two fixes: allow the connection to `tuf-repo-cdn.sigstore.dev`, or run the verification from another machine. Until verification passes, hold off on deployment, because a chart or image that fails the check must not be installed or run.